With an event approaching and the RSVP list thin, a field marketer needs the sales team to invite the right people quickly. Joe Tustin of Cyera described how the company's marketing leadership handled a recent New York event, in a Q&A on Cyera's use of Claude Cowork. They queried all of Salesforce for the tri-state area, covering every opportunity and every contact, and built a list of 3,500 people who fit the demographic they were targeting. They then reached out to every salesperson with that person's own list, and this was reported publicly in the event's Slack channel. According to Tustin, attendee confirmations went from maybe 105 to over 400 in one day.